**Existing gateway sign-in configurations after v2.7032.0**

An administrator whose third-party (3P) Claude Desktop deployment already signs users in on the gateway provider faced no deadline after the 2026-09-22 release, v2.7032.0. The older keys continue to function, and their deprecation came without an end date. That release introduced `inferenceCredentialKind: "external-idp"`, configured through `inferenceIdpOidc` and `inferenceIdpAuthFlow` and shared by gateway and Bedrock. The spellings it marked as deprecated, which only the gateway uses, are `inferenceGatewayOidc`, `inferenceGatewayOidcAuthFlow` and `inferenceCredentialKind: "interactive"`.